**Changing How should Claude work in channels with guests**

**How should Claude work in channels with guests** is the Claude Tag setting that governs Claude's replies in Slack channels containing guest accounts. To change it:

1. Go to `claude.ai/admin-settings/claude-tag`.
2. Open the **Channels** tab under **Claude's access**.
3. Select the channel, its workspace, or **Slack**.
4. Open that page's **Advanced** tab.

The selection in step 3 is the scope, and the chosen value applies to every guest channel in it. Setting the value on a channel's own page limits the change to that channel.